**I was told the Claude Java SDK reflects over every field in a class, private ones included, to build the structured outputs schema. True?**

No. With no annotations present, the SDK includes only properties represented by `public` fields or `public` getter methods, and it excludes non-`public` fields and getters. A `private` field gets in when a `public` getter exposes it, and the property name is derived from that getter.

```java
static class Result {
    public String label;
    private String myValue;
    private String scratch;

    public String getMyValue() { return myValue; }
}
```

This class produces two properties: `"label"` from the `public` field and `"myValue"` from `getMyValue()`. The `scratch` field is `private` and has no getter, so it's left out. Jackson annotations change these defaults: `@JsonProperty` includes a non-`public` member, and `@JsonIgnore` excludes a `public` one.